# Decision guide: keeping or sharing a visual that Claude drew

Claude's inline visuals are the diagrams, charts and tools that appear inside a chat answer, in the flow of the conversation rather than in a side panel. They are a lighter version of Artifacts. They are offered on all plans during the beta, on claude.ai on the web and in the desktop apps, though not yet on mobile. When one turns out to be worth keeping, the right move depends on what you plan to do with it.

| Your goal | What to do |
|---|---|
| Put a snapshot in notes or slides | Hover over the visual and choose "Copy as image" |
| Keep the source code | Hover over the visual and choose "Download as SVG" or "Download as HTML" |
| Reopen the interactive version later | Ask Claude to turn the visual into an artifact |
| Share the interactive version | Ask Claude to turn the visual into an artifact |

The three hover options appear in the corner of the visual. "Copy as image" is the usual choice. It gives you a snapshot, so a student who wants to return to a working slider next week, or to pass an interactive diagram to a classmate, should request the artifact in the chat.

Whichever route you take, check the content first. Claude builds each visual for the question you asked and does not pull it from a verified source, which means it can be wrong in ways that a textbook figure usually is not. Look at it with some skepticism, and compare it with a real source before you treat it as authoritative on a slide or in shared notes.